Get, Update and Delete Service Account Workspace Member are three Claude API endpoints for a single service account's membership in a workspace. `GET` retrieves it, `POST` updates it, and `DELETE` deletes it. All three require an OAuth access token with the `org:admin` scope and do not accept Admin API keys.

```
GET    /v1/organizations/workspaces/{workspace_id}/service_accounts/{service_account_id}
POST   /v1/organizations/workspaces/{workspace_id}/service_accounts/{service_account_id}
DELETE /v1/organizations/workspaces/{workspace_id}/service_accounts/{service_account_id}
```